Elif's operations agent has a tool that restarts servers, and she approves such actions by reading each message and breaking out of the loop when she objects. After a stopped turn was resumed, a restart ran that she had never been shown.

On a message thread (beta) in the Anthropic Python SDK, with `resumption` enabled and the `resumption-2026-10-08` beta, a tool runner that resumes a turn also runs the turn's earlier tool calls. Those calls aren't in the message that it yields, and they run even after a `break`. The exception covers calls that were in the `deferred_tool_calls` of an earlier runner on the same thread when its loop was left early.

To choose which calls run, Elif should finish the turn with `send()` instead, then answer its calls in `thread.messages` herself:

```python
thread.send()
print(thread.messages)
```